**Message Threads and token counting**

Message threads (Claude Messages API beta, header `message-threads-2026-08-12`) hold a conversation server-side so that continue requests send only the messages since the previous response, with no `system` or `tools`. Threads don't support token counting. To get a count for a threaded conversation, count the full conversation from your own copy, together with the `system` prompt and the `tools` definitions, instead of counting through the thread.